**When Claude Code agent view won't open and a subagent list appears**

A count, a list of configured subagents, and an immediate exit: this output from `claude agents` shows that agent view (research preview) isn't available in the current Claude Code environment. Two checks apply, in order. The first is to install the latest version with `claude update`. The second, needed only if updating doesn't help, is to see whether the feature was disabled by a setting or environment variable, namely `disableAgentView` or `CLAUDE_CODE_DISABLE_AGENT_VIEW`.